**Laying out paths for an agent's instruction folder**

An engineer on a property-management app has lease-summary instructions and a template in a repository. The first draft of the Terraform configuration puts `SKILL.md` at the root and the template under `templates/`.

That layout doesn't meet the rules of `anthropic_skill`, the Anthropic Terraform provider resource that publishes a folder of files as a skill. Three conditions apply. All `file` blocks need a `path` beginning with one shared top-level folder. `SKILL.md` has to sit directly in that folder. The folder must be called exactly what the `name` in the `SKILL.md` frontmatter says.

With a frontmatter `name` of `lease-summary`, the blocks become:

```hcl
file {
  path   = "lease-summary/SKILL.md"
  source = "SKILL.md"
}

file {
  path   = "lease-summary/templates/summary.md"
  source = "templates/summary.md"
}
```

Here `path` is the location within the skill, while `source` is where the file lives on disk.